A developer of a note-taking app reads a report of SQL injection in his search sort parameter and doubts it, since the query is parameterised. He asks what the Claude Security plugin for Claude Code does if its fix job reaches the same view.

It declines the finding as not confirmed. In `patches.json`, the fix job's working record, the unit gets `confirmed: false`, meaning the verifier named what in the pre-change code defeats the finding's exploit:

```json
"status": "declined",
"attempts": 1,
"confirmed": false,
"decline_reason": "The verifier found the sort parameter only selects one of three constant column names and the query is parameterised, so the injection the report describes does not work at this revision."
```

A value of `true` is accepted and carried to `patches.jsonl`, but it renders nothing. If a still-reachable path into other code is reported beside `confirmed` false, that path is recorded with the kind `set_aside`.